Some questions are well served by a near-instant reply, and others call for careful analysis before any answer is given. Anthropic's assistant Claude can handle both kinds. For the second kind, Claude can reason first, going through the problem one step at a time and answering only afterward. This ability to take time to reason is called Thinking.